**How a Claude for Government project keeps earlier decisions**

Suppose a user settles on a preferred report layout in one Claude Desktop session and starts another session in the same project later. Brief notes of this kind, covering things such as a decision reached or a preference stated, can persist between sessions of a project in Claude for Government. The part of the project that carries those notes forward is called its memory.